A freelance translator paid for a Claude plan in a busy month, then had two quiet weeks and wondered whether she could simply get her money back for the time she barely used it. The starting rule for paid Claude plans is that payments are non-refundable. Two exceptions apply: a refund is possible where Anthropic's Consumer Terms of Service expressly provide for one, and where the law requires one.

Light use on its own doesn't make a payment refundable. Her first step is to work out whether her payment falls under one of those two exceptions. If the Terms of Service define it as refundable, she can request the refund through the support messenger in her Claude account, which includes a check of her refund eligibility.